**When the `ui.render` hook of a Claude Code mod runs again**

The `ui.render` hook of a Claude Code mod returns what to draw at a render site, a place such as a pane, the band above the prompt, or the spinner. The drawing is a snapshot of what the hook returned on its last run, so anything new appears only after another run. Claude Code reruns the hook unprompted when the site's props change or the terminal's width changes. It doesn't run the hook on a timer, and it can't detect a change to a variable in the mod's module.